A plugin installation setting, in the Plugins API for Claude Enterprise organizations, decides who can use a plugin that the organization owns. Each setting applies either to the whole organization or to a single group, and the endpoints under `/v1/organizations/plugins/{plugin_id}/installation_settings` list, set and remove them. Member-owned plugins are outside their reach. Such a plugin has shares, which record who its owner shared it with, and any installation-settings request for it returns `404`.